The Wonder plugin in the Claude marketplace, which connects Claude to a design canvas where every design is real code, offers six tools for context and information. Every one of their names starts with `get_`, and they cover basic info, Wonder info, design context, design guidelines, additional context and skills:

```
get_basic_info
get_wonder_info
get_design_context
get_design_guidelines
get_additional_context
get_skills
```